Raw pull request counts give a typo fix the same weight as a feature release, which is a problem when measuring what Claude Code delivers. Anthropic's remedy is to pick a class of PR and count only those that merge, locating them by ticket ID, by labels like hotfix or feature release, and by whether Claude was involved. Work that never becomes a PR, such as an incident closed at its root cause or a service cutover, is likewise counted as one finished thing in the place it lands. Anthropic calls this defining your unit of work.